**GitHub through an MCP server or through `gh`: which uses less context in Claude Code?**

The command-line tool uses less. CLI tools such as `gh`, `aws`, `gcloud`, and `sentry-cli` are more context-efficient than MCP servers in Claude Code because they add no per-tool listing to the context, and Claude can run the commands directly.

This remains true even though MCP tool definitions are deferred by default. With deferral, a server's tool names and server instructions still enter the context before Claude uses any of its tools, whereas a CLI tool has no such listing. When a CLI tool is available for the service you need, prefer it, and use `/mcp` to disable servers that you aren't actively using.